Giving a new Claude Managed Agents session access to notes saved in earlier sessions means attaching a memory store (public beta) to it. It is easy to assume that this step uses the memory feature's own beta header, `agent-memory-2026-07-22`, because store management does. The request acts on a session, though, and counts as a session call. Its header is `managed-agents-2026-04-01`. That header belongs with the attach step and must not be added to memory store requests, which return a 400 when both headers are present.